# Server tools stay in the request, custom tools end it

Consider a Messages tool runner trace in which the model first uses web search and then asks for your own weather tool. The search needs no extra request, because the Claude API runs this server tool within a single server span, with a model request before it and another after. Asking for the custom tool finishes that request. The tool runner, an Anthropic SDK helper, executes the tool and sends the result in a second `anthropic.messages.create` request. In OpenTelemetry, that execution is the `anthropic.custom_tool_use get_weather` span.